Sending the same request again, however many times, won't get a new repository or plugin into a Claude Tag Bundle if the organization's setup is what blocks it. One setup behaves this way with a `503`: the Claude organization stores its data outside the US. In that case the Claude Tag API (beta, Claude Enterprise organizations only) gives `503` to each attempt that adds something, yet accepts remove-only requests.